When one prompt holds the full criteria for metal, then polymer, then ceramic and every other candidate material for a part, Claude might lose focus as it tries to weigh the advantages and drawbacks of all of them together. Adding more detail to a single prompt therefore carries a risk of distraction. The alternative is to move each option's criteria into a separate request, run the requests simultaneously and combine the answers afterward, a pattern known as a parallelization workflow.